**Capturing the screen and overriding action config**

Capturing an image of the screen through the computer toolset of the Claude beta Messages API is done by the action named `screenshot`, described by `BetaComputerScreenshotInput`. Its tool use block carries these fixed values:

```
name: "screenshot"
toolset_name: "computer"
```

Config overrides live in objects named after the action they apply to. The overrides for `scroll` go in `BetaComputerScrollConfig`, and those for the screen capture action go in `BetaComputerScreenshotConfig`.